**Q: I've tuned fixed thinking budgets by hand for a long time and I like the control. Should new Claude Sonnet 4.6 code keep doing that?**

For new code, use adaptive thinking. What you describe is extended thinking, the manual mode from earlier Claude models in which you set `budget_tokens` yourself. On Claude Sonnet 4.6 that mode is deprecated.

Adaptive thinking, which Sonnet 4.6 supports, lets the model decide how much to think. You still have a control: the effort parameter steers the amount, and on the Claude API it defaults to `high` for Sonnet 4.6. The current lineup uses adaptive thinking as well, including Claude Sonnet 5.6, the suggested migration target, where it is always on.